**One sister company rose, the other stayed flat**

A holding company owns a bakery chain and a catering business, each with its own Claude Enterprise organization and Cowork cloud sessions. After December 14, 2026, when connector counts began covering more cloud use, the bakery's figures moved up. The caterer's did not, and the developer suspects a bug.

A restriction may be the cause. In the Claude Enterprise Analytics API, customer-managed encryption keys (CMEK) and some other data-handling restrictions can hold three numbers low on any date:

- `distinct_connectors_used_count` in user activity
- `distinct_user_count` for each connector in connector usage
- `unclassified_call_count` for each connector in connector usage

An organization without CMEK can still fall under one of the other restrictions. The way to find out is to ask the Anthropic account team whether one applies, so the developer sends that question before rewriting any code.